A screenwriting app saves scenes through a tool that takes `path` and `contents`. One dialogue-heavy scene reached the tool cut short at a quotation mark. The stream raised nothing, so the developer assumed the arguments were sound.

The tool has eager input streaming on (`"eager_input_streaming": True`), and in that mode the Claude API server no longer validates the input. The Anthropic Python SDK parses tolerantly, so malformed JSON, for example with an unescaped inner quote, can yield a silently truncated or mistyped object. Only JSON it cannot parse at all raises `ValueError`.

The app should validate `block.input` on each `tool_use` block before running the tool:

```python
def valid(args):
    return (isinstance(args, dict)
            and isinstance(args.get("path"), str)
            and isinstance(args.get("contents"), str))

for block in response.content:
    if block.type == "tool_use" and not valid(block.input):
        ...  # skip the tool and return an is_error tool_result
```

This check catches a non-dictionary input and required fields that are missing or not strings.